**Q: Can I paste the connection string from my values file straight into `pg_restore` for a Kubernetes restore of self-hosted Claude Managed Agents? And will whatever `pg_restore` is on my laptop do?**

Neither is safe to assume. The `pg_restore` binary must have the same major version as your database server, and the connection string needs three edits:

1. Change the database to `<database>_restored`, the second database created for the backup.
2. Leave out any password, since the command prompts for it.
3. Point any certificate path at a copy on the machine where you run the command.

Then decrypt with `age` (1.4.0 or later) and load, using the paths to your backup and key:

```bash
age -d -i cma-backup.agekey cma_server-<old-version>.dump.age \
 | PGSSLMODE=require pg_restore -d '<connection-string-for-restored-database>' --no-owner --exit-on-error
```